A developer working on a mobile fitness app sees a healthy balance in her Claude Console organization, all of it from her Claude Ultra plan's monthly API credits. She starts a Claude Code session against that organization and gets this message:

```text
Credit balance too low · Add funds: https://platform.claude.com/spending/billing
```

The balance is real, but it can't pay for this request. API credits included with Max, Ultra, and Team plans cover the Claude API, Claude Managed Agents, the Claude Agent SDK, and the Console playground. They don't cover Claude Code. When an organization holds only these credits and sends a request outside their coverage, such as a Claude Code session, Claude Code displays that line. The link leads to the Console Billing page, where she can add funds.